Before an agent on Claude Managed Agents (beta) can retrieve a page, the address must already have entered the session by a qualifying route. It can arrive in user message text (relayed end-user words qualify), in a `user.define_outcome` event's description, as a web search result's address, or written out in full on a previously fetched non-PDF page. A custom tool, which your application runs, can also supply it in result text if Claude called the tool directly and the result isn't flagged `is_error: true`. The built-in tool held to this requirement is `web_fetch`.